**Can Cowork use the knowledge from my claude.ai project without moving it out of my account?**

Yes. Link the claude.ai project into a Cowork project, and Cowork sessions in that project can draw on its knowledge. You can attach projects from Chat (claude.ai) at any time from the Cowork project's settings. Linking is not a merge: the claude.ai project stays where it is, in your Claude account, and the Cowork project remains a separate thing that lives only on your computer with its own folders, instructions and memory. You end up with two projects, one of which can consult the other's knowledge.